Requests reaching a property-management company's Claude Haiku 4.5 agent are already tagged "maintenance-script" or "lease-lookup" by an upstream router. The developer wants the agent to seek a stronger model's plan more often when writing scripts, without hurting lookups.

With the beta advisor tool (`advisor_20260301`, header `advisor-tool-2026-03-01`), Haiku acts as the executor, the model doing the task, and consults an advisor model for guidance. Anthropic provides two system prompt options. The standard suggestion is a timing block followed by an advice block. The alternative is a single block for Haiku executors whose work is predominantly coding or write tasks, and it replaces the two standard blocks instead of being added to them.

This workload mixes coding with substantial lookup, so a blanket swap is wrong. Either keep the standard blocks everywhere, or gate on the existing tag: the alternative block for "maintenance-script" requests and the standard blocks for "lease-lookup" requests.